**Reference: the 16 tools of the Lumin plugin for Claude**

The Claude marketplace listing for Lumin, a plugin for contracts, templates, e-signatures and PDFs, names 16 tools. The listing presents them as a single list. The groups below sort them by the subject that appears in each name.

*Account and workspace (2 tools)*
- `get_lumin_user_information`
- `get_workspace_info`

*Files and documents (3 tools)*
- `upload_file_to_lumin`
- `lumin_markdown2pdf`
- `search_lumin_documents`

*Templates (3 tools)*
- `lumin_get_templates`
- `lumin_get_template_details`
- `lumin_generate_document_from_template`

*Signature requests (6 tools)*
- `send_signature_request_on_lumin`
- `lumin_send_signature_request_from_template`
- `get_signature_request_on_lumin_by_id`
- `remind_signature_request_signers`
- `cancel_signature_request_on_lumin_by_id`
- `lumin_get_signature_request_file`

*Agreements (2 tools)*
- `lumin_post_agreement`
- `lumin_get_agreement_file`

Signature requests, which ask people to sign a document, form the largest group. One tool in it also belongs with the templates: `lumin_send_signature_request_from_template` sends a signature request from a template. It is counted once here, so the five groups add up to 16.

The names do not follow one pattern. Some begin with `lumin_`, such as both agreement tools and all three template tools. Others place the product name in the middle or at the end, as `get_lumin_user_information` and `upload_file_to_lumin` do. Two names omit it altogether: `get_workspace_info` and `remind_signature_request_signers`. The two tools whose names end in `_by_id` are the ones named for getting and for canceling a signature request.